Wanting tidy transcripts, the maker of a museum guide app puts a label ahead of each function result. The app uses web search alongside its own exhibit lookup, and it replies to Claude with this user message:

```json
{
  "role": "user",
  "content": [
    { "type": "text", "text": "Exhibit lookup:" },
    {
      "type": "tool_result",
      "tool_use_id": "toolu_01PjgRJLbXrXEMZwDNYLnBqk",
      "content": "Gallery 4, open today"
    }
  ]
}
```

In the follow-up to a `tool_use` response with a waiting server tool such as web search, the Claude API rejects this with a 400 `invalid_request_error` that includes `` `tool_use` ids were found without `tool_result` blocks immediately after ``. Text or other content before the `tool_result` blocks causes it, and a missing `tool_result` block produces the same message. Delete the label, and include exactly one `tool_result` for each client `tool_use` block and none for the waiting server call.